A pharmacy-counter app answers staff questions about shelf layout and store procedures from a long handbook placed in its system prompt. Years ago its developer added a boot-time call to the Claude API that asks for a single token, discards it, and thereby gets the handbook into the prompt cache before the doors open.

That `max_tokens: 1` workaround has been replaced by `max_tokens: 0`. The API runs prefill, writes the cache at the `cache_control` breakpoint and returns `content: []`, so there is no one-token reply to throw away. Zero output tokens are billed, though the normal cache-write charge still appears on `cache_creation_input_tokens`. In the Python SDK:

```python
client.messages.create(
    model="claude-opus-5-6",
    max_tokens=0,
    system=[{
        "type": "text",
        "text": HANDBOOK,
        "cache_control": {"type": "ephemeral"},
    }],
    messages=[{"role": "user", "content": "warmup"}],
)
```

If the real requests use adaptive thinking, the warm-up should also carry their `thinking` and `effort` values.